**The Secret check on our MCP tunnel pods prints two names. Carry on?**

*Claude Enterprise, Helm. I switched to a new connect token Secret after a leak and ran this:*

```bash
kubectl -n mcp-tunnel get pods -l app.kubernetes.io/instance=mcp-tunnel,app.kubernetes.io/component=gateway \
  -o jsonpath='{..env[?(@.name=="TUNNEL_TOKEN")].valueFrom.secretKeyRef.name}'
```

No, stop there. Gateway pods read the connect token through the `TUNNEL_TOKEN` environment variable, and this command prints the Secret that each pod reads it from. You may go on to delete the old Secret only when the output holds the new name and no other. Wait until no old pod is left and each new pod is Ready, then run the check again. An install with another install name uses that name in place of `mcp-tunnel`.